**Honestly, we have no idea which workflow to try first with Claude Cowork. Any trick for figuring that out?**

Ask Claude. Anthropic's guide "Deploying Claude across your organization" suggests pointing Claude Cowork at your department's recent intake, whether that is tickets, requests, email volume or whichever system holds the queue, and asking it to categorize the work and say where the time goes. The guide notes that this exercise is itself a Level 1 task, meaning Claude is handed real work and returns a finished deliverable. Anthropic's Legal team did exactly this with 742 Jira tickets, and the resulting analysis reshaped how that team structures its intake.